Task isolation in Claude Code cloud sessions means that each task runs completely apart from the others. A cloud session does its work in a virtual machine on cloud infrastructure, and that machine exists only for one specific task. It includes security controls such as restricted network access and protected credential handling.